**Test plan for a client of the legacy Usage and Cost API**

*Scope:* a client that reads both endpoints of the legacy Usage and Cost API for a Claude Console organization, using Admin API credentials.

**Test 1: request construction.** For January 2025 costs split two ways, the client should produce the equivalent of this call, with `group_by[]` sent once per dimension:

```bash
curl "https://api.anthropic.com/v1/organizations/cost_report?\
starting_at=2025-01-01T00:00:00Z&\
ending_at=2025-01-31T00:00:00Z&\
group_by[]=workspace_id&\
group_by[]=description" \
  -H "anthropic-version: 2026-10-21" \
  -H "x-api-key: $ANTHROPIC_ADMIN_KEY"
```

Check that `starting_at`, `ending_at` and both headers are present.

**Test 2: following pages.** Query `/v1/organizations/usage_report/messages` over the same month with `limit=7`. Mock a reply holding `"has_more": true` and `"next_page": "page_xyz..."`. The client passes if its second request repeats the original parameters and adds `page=page_xyz...`.

**Test 3: stopping.** Mock a reply in which `has_more` is `false`, and confirm that no further request is sent. Run tests 2 and 3 against the cost client too, because both endpoints paginate.

**Test 4: late usage.** Return an empty time bucket (a fixed reporting interval) that ended ten minutes ago, then return it filled on a later call. The client should replace the first value. Usage typically lands within about 30 minutes after an API request completes, longer delays happen, and recently closed buckets can be incomplete or empty in the meantime.

**Test 5: unknown service account.** Include a usage row with an `svac_...` ID missing from the organization's own service account list. The client must keep the row, because some Claude Managed Agents sessions report usage under an Anthropic-managed service account that is not listed with those the organization created.